**Why agents change the enterprise threat model: a passage on Anthropic's "Zero Trust for AI agents"**

Security teams have long relied on a gap between the moment a vulnerability is found and the moment it is exploited. In "Zero Trust for AI agents," an article published on May 27, 2026, Anthropic stated that frontier AI models are compressing that gap from months to hours. The compression helps both sides. Defenders who adopt these tools find and fix bugs faster. Attackers speed up as well, either by adopting the same tools or by waiting for defenders to release patches and then reverse-engineering those patches into exploits.

Anthropic argued that this is a present condition and not a future concern. Its evidence was that models can already find serious vulnerabilities that traditional tooling and human reviewers have missed for years.

For an organization that deploys autonomous AI agents, the article says the acceleration matters twice. The first exposure is shared with every other system: the infrastructure that agents run on faces AI-accelerated offense like the rest of the organization's estate. The second is particular to agents, which bring autonomy into the environment by interpreting goals, selecting tools, and executing multi-step operations.

Two consequences follow in Anthropic's account. Traditional access controls won't stop an agent from misusing permissions it was legitimately granted. Monitoring also has to account for attacks designed to succeed through persistence rather than exploitation.